**I'm new to this. My agent needs to install libraries from PyPI and npm, but I want the network locked down otherwise. Is there a shortcut?**

There is. In a Claude Managed Agents (beta) cloud environment, choose `limited` networking, which restricts the sandbox to the hosts in `allowed_hosts`, and set `allow_package_managers` to `true`. That flag opens a set of public package registries and code hosts in addition to your own list. It is `false` unless you set it. Using the Python SDK:

```python
environment = client.beta.environments.create(
    name="python-dev",
    config={
        "type": "cloud",
        "networking": {"type": "limited", "allow_package_managers": True},
    },
)
```

The set includes `pypi.org` and `registry.npmjs.org`, and also code hosts such as `github.com`. Anthropic maintains the list and can change it.